**One teammate shouldn't have access to our Anthropic grant on Claude Enterprise anymore. Do I uncheck the grant on the role?**

Not for a single person. In Claude Enterprise, a grant (a program that Anthropic issued to your organization) is added to a custom role, and the role is assigned to groups of members. To remove one person, take them out of the role's groups.

Clearing the checkbox removes the grant from the role itself. When that is what you want, edit the custom role under Organization settings > Roles, open the Models tab, clear the grant's box in the Grants section, and save. Only an Owner or Primary Owner can change which grants a role has.